Column 64 in Excel is BL, not BK, and row 5 of a pandas DataFrame corresponds to Excel row 6 because Excel rows are 1-indexed. These two examples illustrate the column mapping and row offset checks for spreadsheet formulas. A third check comes before the full model is built: trying 2-3 sample references to see that they return the right values. Together the three form the essential formula verification checks in the xlsx skill of the excel-demo, part of the anthropics/claude-agent-sdk-demos repository.